`allowedMcpConfigFlagServers` in Claude Code (v2.1.359 or later) is an array of strings, each one the exact name of an MCP server that an app may pass with `--mcp-config` while `disableSideloadFlags` is on. It has Managed scope and is unset by default. Set the same list in each admin source that sets `disableSideloadFlags`. Placement matters: if the list goes into a source that doesn't set `disableSideloadFlags`, Claude Code might ignore the rest of the organization's policy.